**Q: A teammate says tool definition changes have to wait for fresh conversations when we adopt Claude Sonnet 5.6. We're on Claude Haiku 4.5. Is she right?**

That advice applies to teams leaving Claude Sonnet 5.5 or Claude Haiku 5.5. From Claude Haiku 4.5, or from Claude Sonnet 5, Sonnet 4.6, Sonnet 4.5 or Sonnet 4, you can change the system prompt or tools at the moment you switch to Claude Sonnet 5.6.

There is one exception. If a conversation already holds blocks from a model with preserved thinking, also drop the failing blocks: send the `thinking-binding-controls-2026-08-01` beta header and set `prefix_mismatch_behavior` to `"drop_block"` under `thinking.block_binding`. After the switch, keep conversations append-only, since by default Claude Sonnet 5.6 returns a 400 error when anything before a returned thinking block has changed.